Fatima Sabar, CEO and Founder of Bluenote, set out the company's long-term ambition in Anthropic's customer case study on Bluenote. Her company uses Claude to build AI agents for life sciences organizations. According to Sabar, the company envisions Bluenote as "a deeply embedded layer of intelligence that supports life sciences from discovery through development and delivery, and evolves alongside the science itself." The statement is phrased as a vision. It names three stages, which are discovery, development and delivery, and it expects the product to change as the science changes.